Game characters that remember what a player said and adapt to the player's choices, and tutors that adjust to each learner's skill level, were among the community ideas Anthropic highlighted on July 25, 2025. Early users had built these AI-powered games with NPCs and these personalized learning tools as interactive artifacts in the Claude app, a capability known as Claude-powered artifacts.